# Code review: stopping a request in a Java agent service

The service under review runs on Java 17 and was upgraded to version 3.19.0 (2026-12-09) of the Anthropic Java SDK for async tools. That release added `status` on tool results, the `wait_20261101` tool and `capabilities.async_tools`. For Managed Agents it added `async_tools` on sessions and deployments and `permission_policy` on custom tools.

The pull request gives up on slow calls like this, where `future` is the `CompletableFuture` returned by an asynchronous API method:

```java
future.orTimeout(30, TimeUnit.SECONDS);
```

**Comment 1: this does not stop the request.** `orTimeout` leaves the HTTP request running, and so does `completeExceptionally`. What 3.19.0 changed was cancellation:

```java
future.cancel(true);
```

On Java 9 or later, this aborts the in-flight request, prevents another retry, and closes a response that still shows up. Older SDK versions let the request finish in the background even after a cancel.

**Comment 2: the stop button needs a new assumption.** The service also cancels the future returned by `send` on a `BetaMessageThreadAsync`, then expects the reply to appear in the thread's `messages()`. That matched earlier versions, where the turn stayed in progress until the response arrived and the reply was recorded. Version 3.19.0 made the cancel end the turn on Java 9 or later, drop the messages it added, and allow the next turn immediately, except when the reply arrives at that same moment. `StructuredBetaMessageThreadAsync` changed the same way, and closing the `sendStreaming` stream before its response arrives also ends the turn.